**Q: I pasted our Subject prefix into the Google Cloud attribute condition for Claude Tag's federated agent access, and every token exchange is refused. What's wrong with this?**

```
assertion.sub == "wimse://identity.anthropic.com/org/<your organization ID>/agent/"
```

The `==` operator is the problem. Every subject in Claude's identity tokens continues past the prefix with an agent's ID, so no subject ever equals the prefix alone and the condition never matches. To accept all agents in your organization, use `startsWith` on the prefix:

```
assertion.sub.startsWith("wimse://identity.anthropic.com/org/<your organization ID>/agent/")
```

To accept one specific agent, keep `==` but compare against that agent's full subject, including its ID, after checking that it starts with your prefix.